Eleven numbered sections, preceded by a Statement of Compliance, make up a protocol written to the NIH/FDA format for Phase 2 and 3 trials. Numbering begins at 1 Protocol Summary. The last three are 9 Statistical Considerations, 10 Supporting Documentation and Operational Considerations, and 11 References. This outline comes from the template that Anthropic bundles with its clinical-trial-protocol skill in `anthropics/healthcare`, stored as `assets/FDA-Clinical-Protocol-Template.md`.